**Seeing who is pending, approved or denied for a Zoom meeting**

To find out which people have registered for a Zoom meeting, a client asks the Zoom REST API for registrants of one status: `pending`, `approved` or `denied`. The result is read from the response's `registrants` field, which the `axios` code in the Zoom plugin's Meeting Automation guide accesses as `response.data.registrants`. The status is passed as a query parameter on a `GET` request to the meeting's registrants endpoint:

```
GET https://api.zoom.us/v2/meetings/{meetingId}/registrants?status={status}
```